Deciding where a link opens in an iOS app that hosts Zoom virtual-agent web content comes down to a few choices in the partner-built Zoom plugin's guidance. If the route is trusted and stays in the app, the answer is `WKNavigationActionPolicyAllow`; if the policy sends links to the system browser, the call is `UIApplication.openURL`. Developers may optionally add an in-app browser, for example `SFSafariViewController`. These choices make up the "URL Handling Policy" in `js-bridge-patterns.md`.